The kind of credential matters when calling the beta Claude Tag API. If it is anything other than a scoped API key bound at the organization level, the API can refuse the call with a 403. A different code, `api_key_scope_missing`, covers a key that lacks the scope a request needs. The code for the wrong kind of credential is `organization_level_scoped_api_key_required`.